An MCP server or plugin that finishes connecting after a conversation has begun, a provider that drops out, or a changed permission can each alter the `tools` array between Claude API requests. On models that run the preserved-thinking prefix check, such as Claude Fable 5.1, `thinking` blocks produced under the earlier list then stop verifying. The preventive step is to send the complete set of tools from the first request. In the diagnosis header and the `prefix_diff.py` diff script, an addition or removal of this sort is called `tool_set_changed`, and its kind is `tools_changed`.